Which agents should have their sessions reviewed for risky behavior on a self-hosted Claude Managed Agents server? The best practice is all of them. With that setting, an agent created afterward comes under review with no further action from you. You make this choice when you turn on risk detection, where picking the agents is followed by running a first check.